**Finding the bank date and net sum of a Stripe settlement**

The date a Stripe settlement reached the bank is stored as a Unix timestamp in `arrival_date`, and the sum left after fees is stored in cents in `amount`. The `id` field identifies the record, and reconciliation considers only those with a `status` of `paid`. The month-end-prep skill's settlements reference (Anthropic's Small Business plugin) lists these as key fields of Stripe Payouts, which the Stripe connector delivers as payout objects together with the balance transactions inside each one.